Thousands of short messages reach a bike-share app's help desk every day, and each needs only a category so it lands in the right queue. The developer wants the call to be quick and cheap. Claude Haiku 5.5 (`claude-haiku-5-5`) fits: among current models it is the fastest and most cost-effective, and at `low` effort it handles simple, high-volume work such as classification. Effort is set through `output_config`.

With the Anthropic Python SDK, the request looks like this, where `classification_prompt` holds the instructions and the ticket text:

```python
import anthropic

client = anthropic.Anthropic()
DEFAULT_MODEL = "claude-haiku-5-5"

message = client.messages.create(
    model=DEFAULT_MODEL,
    max_tokens=2048,
    output_config={"effort": "low"},
    messages=[{"role": "user", "content": classification_prompt}],
    stream=False,
)
```

The whole prompt travels as a single user message. If the problem demands deep subject expertise, many intent categories or complex reasoning, the larger Sonnet model is an option.